Devon spent a month connecting his team's Model Context Protocol (MCP) server to the company's production authorization server. His notes list what worked, what needed a patch, and two places where the specification gave him no answer. The notes sit in a private wiki.

The MCP Authorization Interest Group collects this material as deployment experience reports. These reports describe how implementers have integrated the current MCP authorization spec with real authorization servers, and where the spec falls short. The spec pieces involved are OAuth 2.1, RFC 9728 Protected Resource Metadata, RFC 7591 Dynamic Client Registration, and Client ID Metadata Documents. Devon can post his findings in a thread in the `#auth-ig` channel on the MCP Contributors Discord, or ask for time on the group's biweekly call, where deployment reports are part of the agenda.